An AWS-focused retailer asks its systems administrator, Femi, to make sure that Claude Code on managed workstations talks to Amazon Bedrock and nothing else. He needs the exact file contents.

Claude Code's `allowedProviders` key, which restricts the API providers available to a managed machine, belongs in endpoint-managed settings and needs Claude Code v2.1.285 or later. This `managed-settings.json` allows Amazon Bedrock alone:

```json
{
  "allowedProviders": ["bedrock"]
}
```

If the retailer also enables the Mantle endpoint, Femi has to list it as well:

```json
{
  "allowedProviders": ["bedrock", "mantle"]
}
```

Listing providers may not complete the job, because some endpoints additionally need an endpoint variable set in a managed `env` block. Femi confirms whether that applies to the endpoints his company uses before he distributes the file.